Three handlers in a climbing gym's membership app repeat the same code to package a looked-up policy paragraph for Claude Opus 5.6 (`"claude-opus-5-6"`). The developer wants one Go function for the job and needs to decide what it returns.

The paragraph travels to the Claude API as a `search_result` block, the block for text your application retrieved. In the Anthropic Go SDK, the function should return `anthropic.ContentBlockParamUnion`, a struct whose `OfSearchResult` field selects that kind of block. `OfSearchResult` takes a pointer, so the struct literal starts with an ampersand: `&anthropic.SearchResultBlockParam{...}`. The union value is then handed to `anthropic.NewUserMessage` as a content block.

```go
func policyBlock(source, title, text string) anthropic.ContentBlockParamUnion {
    return anthropic.ContentBlockParamUnion{OfSearchResult: &anthropic.SearchResultBlockParam{
        Source:    source,
        Title:     title,
        Content:   []anthropic.TextBlockParam{{Text: text}},
        Citations: anthropic.CitationsConfigParam{Enabled: anthropic.Bool(true)},
    }}
}
```

```go
msg := anthropic.NewUserMessage(
    policyBlock("https://gym.example.com/freeze", "Freezing a membership", "Freezes start on the first of the month."),
    anthropic.NewTextBlock("When does my freeze begin?"),
)
```

Each `TextBlock` in the reply carries its cited text in `Citations`.